# How to add your CA to a Claude Enterprise MCP tunnel

When an MCP tunnel in Claude Enterprise uses certificates that you issue, your certificate authority (CA) has to be active on the tunnel, or requests fail. Complete this procedure before you deploy any server certificate signed by that CA.

**What you need:** OpenSSL 3, someone with the Owner or Primary Owner role, and `ca.crt` from a CA that is dedicated to this tunnel and meets the CA certificate requirements.

**1. Print the fingerprint.** In the directory that contains `ca.crt`, run the following to get its SHA-256 fingerprint:

```bash
openssl x509 -in ca.crt -noout -fingerprint -sha256 | cut -d= -f2 | tr -d : | tr A-F a-f
```

Keep the output for step 3.

**2. Hand the file to an Owner.** Send `ca.crt`, and keep the CA key secret. The Owner goes to **Organization settings > Tunnels** in claude.ai (https://claude.ai/admin-settings/tunnels), opens the page for the tunnel, and uploads the file with **Add certificate**.

**3. Compare fingerprints.** Ask the Owner to copy the full fingerprint from the row that was just created, and compare it with your output. On a mismatch, the Owner revokes that one row and adds the file again. Other rows stay as they are, because revoking a CA that is in use causes requests to fail.

**4. Wait 1 minute.** A new CA may not take effect immediately. After the minute has passed, go on with the task that needed the CA, such as deploying a server certificate.